The only IT administrator at a furniture maker likes to run software on the company's own machines, while his manager would rather have someone else operate it. They want to know which options exist before connecting their business systems to Claude.

AnythingMCP, the Claude marketplace plugin that turns business APIs into tools Claude can use, comes in both forms. It is available self-hosted, under the AGPL license, or as a cloud service. The administrator's preference matches the self-hosted version, and the manager's matches the cloud version. The AnythingMCP listing gives three further details about the product: it is EU-hosted in Frankfurt, it is GDPR-ready, and it was built in Freiburg, Germany. Those three descriptions are the listing's own claims about AnythingMCP.